Okta supports MCP Enterprise-Managed Authorization through Cross App Access (XAA) and is listed as Available for both issuing and accepting ID-JAGs, or Identity Assertion JWT Authorization Grants. Issuing comes included in Okta SSO for Identity Engine orgs. That inclusion has a cap of 250 ID-JAGs per user per resource app per month. An organization that needs a higher volume requires Okta for AI Agents.